**Q: What happens in a Claude Code cloud session when an MCP server wants me to fill something in or open a URL?**

A: You get a card for each kind of request from an MCP (Model Context Protocol) server. Claude Code 2.1.316 added a form card to cloud sessions, where you can fill in or decline a form that the server asks for; before that, the request was canceled without you seeing it. Claude Code 2.1.317 followed with a link card, where you can open or decline a link that the server asks you to visit; previously that request went unseen.